**Q: A coworker sent me a Claude Code mod from a marketplace I've never heard of. It's only a plugin, so how much damage could it do?**

Quite a lot, because a mod is code that runs inside Claude Code with your permissions. A mod is a plugin made of JavaScript or TypeScript event handlers, and once it loads it acts on your machine as you. It can read and write files anywhere your user account can, start programs, and make network requests. Your secrets are within reach too: it can read environment variables and settings files, so an API key that you keep in either place is exposed to it. Install a mod only when you trust both its author and the marketplace it comes from.